Microsoft Foundry (hosted on Azure) supports threshold compaction for seven Claude models: Claude Opus 5.5, Claude Opus 5, Claude Opus 4.8, Claude Sonnet 5.6, Claude Sonnet 5.5, Claude Sonnet 5 and Claude Haiku 5.5. The feature is in beta and is used through the Messages API. With it enabled, the API writes a summary of older conversation context during a request once input tokens reach the configured trigger.